A logistics company runs its dispatcher assistant on Microsoft's cloud and reaches Claude Opus 5.5 through Claude in Microsoft Foundry. Dispatchers complain about waiting for replies during the morning rush. The lead engineer has assumed that trying the speed-oriented option would mean moving the integration to the first-party Claude API.

No move is needed, provided that one condition holds. As of October 15, 2026, fast mode for Claude Opus 5.5 is available on Claude in Microsoft Foundry for deployments hosted on Azure. The engineer should therefore confirm two things: that the deployment uses Claude Opus 5.5, and that it is hosted on Azure.

On the same date, fast mode for Claude Opus 5.5 left research preview, so it no longer takes an access request. Fast mode for Claude Opus 5 and Claude Opus 4.8 is still in research preview.